A sneaker reseller in Istanbul asks Claude for a short product video and adds that he wants it "müzikli", with music. He wonders whether the usual rule against background tracks will override his request.

It will not. The QuickDesign skill in the anthropics/claude-plugins-community repository normally adds these lines to Seedance 2.0 reference-to-video (R2V) prompts with quoted speech:

```
No music score. No subtitles or on-screen text.
```

The skill tells Claude to skip them only in two cases. One is an explicit request for music, with examples such as "with a beat", "cinematic score" or "müzikli". The other is an explicit request for burned captions, such as "with subtitles", "altyazılı" or "TikTok-style text overlay". Without an explicit request of either kind, the lines stay in, because the skill's authors say unrequested music and subtitles kill the authentic creator vibe.